**ClaudeBot, Claude-User and Claude-SearchBot**

ClaudeBot, Claude-User and Claude-SearchBot are the three web robots that Anthropic operates. ClaudeBot gathers data from the public web for model development. Claude-User retrieves web content at the direction of people using Claude. Claude-SearchBot serves web search. Anthropic keeps these jobs in separate robots to give website owners transparency and choice, so a site can permit the bots it wants to have access to its content and limit the rest.